**Rules for the `options` key in a Claude Code plugin**

`options` restricts a `userConfig` field in a Claude Code plugin manifest (a value the user is prompted for) to a fixed list, and it requires Claude Code v2.1.271 or later. It applies only to a field of type `string` that isn't `multiple` or `sensitive`. Every entry is a plain label of 1 to 64 characters. The field also needs either a `default` set to one of the listed values or `required: true`, which makes the user pick one. Breaking these rules stops the plugin from loading. Run `claude plugin validate` in the shell to see anything else it rejects.